A developer compares two configurations of a spreadsheet formula helper built on the Claude API. One is clearly stronger overall. On four test items, though, the weaker configuration passes and the stronger one fails, and he is tempted to record these as surprising weaknesses.

Anthropic's eval health checklist calls these inverted items and treats them as a smoke test, a quick signal that something in the eval may be broken. Where a clearly weaker variant outscores a clearly stronger one on an item, the explanation is far more often a case or grader bug than a real inversion. The grader is whatever decides pass or fail.

Those four items are a good place to look closely. He can read each prompt, independently re-derive its expected formula, and check whether the grader rejects a correct answer or accepts a wrong one before drawing conclusions about either configuration.